**Q: I'm new to video apps. When someone enters a session, starts sharing, or exits, how should a Mac app built on the Zoom Video SDK model those moments?**

Model each one as an explicit transition, meaning a defined move from one state of the app to another. The partner-built Zoom plugin in Anthropic's knowledge-work-plugins GitHub repository gives this advice in its Video SDK skill for macOS: "Treat join, share, and leave as explicit transitions." Those three actions are the ones it names. The advice sits beside two other design points for Zoom Video SDK macOS apps: centralize SDK access in a coordinator/service boundary, and keep render state separate from transport/session state.